**How to run blocking callbacks safely with the Anthropic Java SDK**

Suppose each response from the Claude API triggers a database query inside a `thenApply` callback. In the Anthropic Java SDK, such callbacks run on the client's completion executor, the executor that also starts async requests and handles their responses.

**1. Recognize the limit.** By default that executor has no more than 64 threads. If slow queries hold every one of them, new work falls to the submitting thread, which can stall the code that made the call or one of the HTTP client's threads.

**2. Supply your own executor.** The `completionExecutor` builder method, available in the latest version of the Java SDK, replaces the default:

```java
import com.anthropic.client.AnthropicClientAsync;
import com.anthropic.client.okhttp.AnthropicOkHttpClientAsync;
import java.util.concurrent.Executors;

AnthropicClientAsync client = AnthropicOkHttpClientAsync.builder()
    .fromEnv()
    .completionExecutor(Executors.newVirtualThreadPerTaskExecutor())
    .build();
```

**3. Adjust for your Java version.** Virtual threads need Java 21 or later. On an older runtime, change one line:

```java
    .completionExecutor(Executors.newCachedThreadPool())
```

**4. Dedicate the executor to this client.** When the executor you pass is an `ExecutorService`, the client shuts it down on close. Another client or an unrelated part of the application using the same executor would lose it at that moment, so create a fresh one for this purpose, as the example does inline.

**5. Keep stream handling apart.** Handlers for async streams run on a different executor, the `streamHandlerExecutor`. Never give one bounded executor, meaning one with a fixed cap on threads, to both settings. A stream occupies its thread until the stream ends, so a handful of open streams could consume the whole pool and hold up every other async call.